**Tokens for today I can get. Where do I get today's spend in dollars for our Anthropic organization?**

The only place is `GET /v1/organizations/analytics/cost`, part of the Usage and Cost Analytics API (beta). It covers today only up to the `data_refreshed_at` timestamp in the response, which marks where complete data ends, so the most recent hours may be missing.

The legacy `GET /v1/organizations/cost_report` can't help. It reports by day and stops at the last UTC midnight, so the current day is never in it. It also leaves out Priority Tier costs, unlike the legacy `usage_report/messages`.